A travel-booking app suddenly gets `400` errors whenever it starts a session or sends a message to its itinerary agent. Oddly, the tool results that the app posts still go through.

This pattern matches a paused agent on a self-hosted Claude Managed Agents server. While the pause lasts, the server rejects new sessions, messages and tool confirmations with a `400` error in which `error.details.error_code` is `agent_paused`. A coordinator that lists the paused agent as a subagent gets the same error when a client tries to open a new session for it.

Tool results are the exception. The server keeps accepting them, unless the same request also contains an interrupt. The developer can check `error.details.error_code` for `agent_paused` and show travelers an "unavailable" notice, since new work is refused until the agent is unpaused.